**Invalid settings stay handled the same way when Claude Code starts from cache**

Launching Claude Code on cached server-managed settings doesn't bring back an entry that failed validation or loosen a key that fell back to a stricter value; the outcome of the original fetch carries over. The two retention keys are a special case: a bad value for `desktopSessionCleanupPeriodDays` or `cleanupPeriodDays` is kept in the cached copy, yet Claude Code never applies it. The cache in question is the file `~/.claude/remote-settings.json`.